**Validation Strategy in the Modernization Brief**

Validation Strategy is section 6 of `MODERNIZATION_BRIEF.md`, the phased plan that the `/code-modernization:modernize-brief` command in the code-modernization plugin for Claude Code writes for a legacy system. It states which combination of validation methods applies, and it does so per phase. The command names five methods to draw from: characterization tests, contract tests, dual-execution diff, property-based tests and manual UAT. A brief has 3–6 phases, and each one gets its own combination.